**Q: What happened to BashOutputTool and AgentOutputTool in Claude Code?**

Claude Code 2.0.64 unshipped both of them in favor of a single, unified tool named TaskOutputTool. From that version, TaskOutputTool took the place of AgentOutputTool and BashOutputTool.

The same release changed how agents and bash commands can run. As of 2.0.64, they can run asynchronously and send messages to wake up the main agent. A third change in 2.0.64 concerned auto-compacting, which the release made instant.